Omar, an operations analyst at a company on Claude's Team plan, keeps his process documents in Google Drive. He wants to pull them into a Claude project that he has shared with his organization, but he can't get them in and has been downloading copies by hand.

Google Drive files can be added to a project's knowledge base (the documents Claude references in every chat of the project) from the "Add" or "+" menu under "Context" or "Files," but conditions apply. Drive has to be connected to Claude first. The option works only in private projects. And on Team and Enterprise plans, an Owner must enable it before it can be used. Omar's shared project fails the second condition. To add files from Drive, he needs an Owner to enable it, his own Drive connection, and a private project.